**Where security review tooling finds a plugin scan outcome**

Tooling that needs the scan verdict on newly stored Claude Enterprise plugin versions depends on one prerequisite: the organization must have content scanning turned on in its claude.ai settings. That option is absent for an organization on zero data retention or on customer-managed encryption keys. Even where it is on, coverage is incomplete, since certain versions are exempted by claude.ai. For the versions that do get scanned, the Plugins API field to read is `content_scan`.